A solo developer is making an interactive fiction game in which the player and Claude trade dozens of turns. Each request resends the whole story so far, and he wants that history reused without tracking which message needs a tag.

Automatic prompt caching on the Claude API is the right default for a multi-turn conversation like this. The manual pattern puts a breakpoint, the marker that ends a cached prefix, on the last content block of the most recently appended turn, so each following request reuses the entire prior conversation. Automatic caching gives that same placement with no marker bookkeeping. He adds one top-level field to the request:

```json
"cache_control": {"type": "ephemeral"}
```

The system places the breakpoint on the last cacheable block and advances it as the story grows. Where a model or platform lacks automatic caching, he uses the manual pattern with explicit markers.